# Design note: what server-managed settings cannot do for Claude Code telemetry

An organization rolling out OpenTelemetry for Claude Code may hope to keep the whole setup in server-managed settings, whose `env` block Claude Code fetches at startup wherever those settings apply. For cloud sessions in Anthropic-hosted environments, three tasks fall outside that block and need their own place in the plan.

**Network reachability is set on the environment.** Claude Code sends a cloud session's export over that session's network. Whether data reaches the host named in `OTEL_EXPORTER_OTLP_ENDPOINT` is therefore a question of the environment's network access level. If sessions at the chosen level cannot reach the collector's domain, someone must add the domain to the environment's allowlist. No server-managed setting can add domains to that allowlist, so a correct endpoint in the `env` block is not enough to guarantee delivery.

**Claude Tag channels are configured on a shared environment.** Claude Tag sessions take their telemetry variables from the environment they run in. The environment to edit is the shared one that is either the organization's default or pinned to the channel, and it receives both the allowlist entry and any variable changes.

**Cowork is a separate configuration.** Because server-managed settings are not delivered to Cowork sessions, the telemetry variables in the server-managed `env` block don't configure them.

| Task | Where it is done |
| - | - |
| Allowing the collector's domain | The environment's allowlist |
| Claude Tag telemetry | The shared default or pinned environment |
| Cowork telemetry | Separately from server-managed settings |